Reconnecting an old GitHub organization brought a surprise for a ski-resort booking team: repositories reappeared in Claude's list, although the team had cleared both lists while the organization was disconnected.

A Bundle in the Claude Tag API (beta; Claude Enterprise organizations only) keeps access to a GitHub organization that was disconnected and to a repository that the GitHub App stopped reaching. Get Bundle Repositories omits both kinds, and clearing the write access and read-only lists leaves them in place. The access can work and be listed again if the connection or the repository comes back.

The place to change it is claude.ai. The API offers one exception: adding `owner/*`, as below, drops access to the repositories that the GitHub App stopped reaching in that GitHub organization.

```json
{"repositories": ["acme/*"]}
```